Claude Fable 5 was the first model to properly use the internal debugging tools of Cognition, the company that builds the AI software engineer Devin. It paged through logs in the browser and drew conclusions despite the noise. The July 10, 2026 claude.com article on Cognition credited the model's long horizon, the length of time it could work self-sufficiently, to its staying clear-headed in messy context.